The Content Mapping Reference of the pitch-deck skill, in the Pitch Agent plugin of Anthropic's anthropics/financial-services repository, begins template analysis by having Claude scan each slide for content areas. It lists eight kinds: title/header placeholders, subtitle/definition areas, content boxes (which may have label sidebars), table placeholders, chart/visual areas, metric callout boxes for highlighted key figures, footnote/source bars at the bottom for citations and notes, and a logo placeholder, usually in the top-right corner.